A developer at a small property-management firm has been asked to put Zoom calling inside the company's tenant portal. She wants one page that names the messages involved before she writes any handlers.

That page is the Smart Embed Event Contract, a reference file in the phone skill of the partner-built Zoom plugin for Claude. The plugin lives in Anthropic's knowledge-work-plugins GitHub repository and is meant for planning, building and debugging Zoom integrations. The file's path is:

```
partner-built/zoom-plugin/skills/phone/references/smart-embed-event-contract.md
```

It has four parts: the core initialization and command messages (such as `zp-init-config`), the core emitted event types (such as `zp-call-ended-event`), field-level reliability notes on `callId`, `callLogId` and `event.id`, and security and resilience practices. Reading all four gives her the message names, the identifiers to track and the checks to add.